Listing and deleting remain possible for Anthropic's accounts even when one tempting shortcut has been taken on your Google Cloud bucket. An admin retiring customer-owned storage in the Enterprise Frontier Safeguards (EFS) beta should take away the `google_storage_bucket_iam_member` grants, and only once the Anthropic account team has confirmed that the bucket is no longer in use by Anthropic. The shortcut that leaves Anthropic's access in place is disabling the bucket's encryption key.